**Q: Our team reaches Claude through Google Cloud, the Anthropic managed option. How do I fetch a single model's details there with curl?**

For Google Cloud (Anthropic managed), the beta Get a Model call goes to `claude.googleapis.com`, and the URL itself carries your project and workspace ID:

```bash
curl https://claude.googleapis.com/v1/projects/$ANTHROPIC_GOOGLE_CLOUD_PROJECT/locations/global/workspaces/$ANTHROPIC_GOOGLE_CLOUD_WORKSPACE_ID/invoke/v1/models/$MODEL_ID \
    -H 'anthropic-version: 2026-10-21' \
    -H "Authorization: Bearer $(gcloud auth application-default print-access-token)"
```

The location segment is `global`, and the familiar `/v1/models/$MODEL_ID` path comes after `/invoke`. For the bearer token, the command runs `gcloud auth application-default print-access-token` inline and places its output in the `Authorization` header. It also sends `anthropic-version: 2026-10-21`. `MODEL_ID` can be a model identifier or an alias.